# One Pull Request Through `validate-plugins`, Step by Step

This is the sequence of numbered checks when the `validate-plugins` action from anthropics/claude-plugins-community runs on a PR in a Claude plugin marketplace repository. Each run installs `@anthropic-ai/claude-code` fresh, since the Zod definition inside that package is the source of truth for the marketplace and plugin schema. The action keeps no vendored or fetched JSON Schema.

**Step 11, invariants.** The static policy rules run on the full marketplace file, whatever the PR changed.

**Step 20, cli-marketplace.** `claude plugin validate <marketplace.json>` performs the canonical schema check. This step also always covers the full file.

**Step 30, cli-external.** From here on the steps are diff-gated to keep PR CI fast. Each changed external plugin is cloned at its pinned SHA. If the entry ships a `plugin.json`, `claude plugin validate` runs against it exactly as strictly as the CLI does, so extra keys fail. A `strict:false` (skills-only) entry without a `plugin.json` is not failed for the missing manifest. The action synthesizes a minimal manifest that mirrors how the marketplace loads such entries, and validates that.

**Step 40, cli-local.** Every in-repo plugin folder that the PR touched gets its own `claude plugin validate` run.

**Step 41, aux-files.** In the changed folders, `.mcp.json`, `.lsp.json` and `hooks/hooks.json` are parsed as JSON. The runtime always probes these files, and a malformed one causes a crash.

The later steps can be switched off. `skip-external` disables step 30, and `skip-local-folders` disables steps 40 and 41. Each is `false` unless set.